The last cacheable block in a Claude API request can be cached without anyone tagging it. Developers get this behavior, called automatic prompt caching, by writing `cache_control: { type: "ephemeral" }` as a sibling of `model`, `max_tokens`, `system` and `messages` in the object passed to `client.messages.create` in the TypeScript SDK. Because the field belongs to the request as a whole, the content blocks themselves stay unmarked, and the API selects the final block that is eligible for caching.